**`message-threads-2026-08-12`: what it turns on**

`message-threads-2026-08-12` unlocks message threads, a beta feature of the Claude Messages API in which the server keeps a conversation for a short time so that later turns carry only new messages. The header is required. It accompanies the `thread` parameter in the request body, which looks like this on the first turn:

```json
"thread": {"type": "create"}
```

A request that uses threads needs both pieces: the `thread` parameter and this beta header. The response that comes back is the usual message.